**Building plans and summarizing households in Claude**

Creating a new client plan, updating an existing one, reviewing and applying strategies, and getting ready for a client meeting can all happen in Claude through the Strategic Advice Manager planning engine, supplied by the Conquest Planning connector. Natural-language summaries of Tamarac accounts and households, along with a MoneyGuide financial plan snapshot, come from the Envestnet connector. Both belong to Anthropic's Claude for Financial Advisors.